The printer at a two-person accounting practice is running low again, and the partner who usually reorders supplies wants to hand the errand over.

Claude Duet can make the purchase with Link, Stripe's digital wallet, once Link is connected. The payment takes four steps:

1. He asks Claude Duet for what he needs, such as "Reorder ink for the office printer."
2. Claude Duet finds the item and asks him to approve the purchase.
3. He creates or signs in to his Link account in the Link mobile app or at app.link.com, then approves the Spend Request, Link's request for permission to pay.
4. Claude Duet pays with a one-time card scoped to the merchant and amount.

A business may still decline or block checkout after approval. Link works only in Claude Duet, a research preview for Pro and Max plans in the US, with a US payment method.